Claude Fable 5.2 scored 88.9% at $1.34 USD per attempt on Anthropic's internal agentic-coding benchmark, a figure from a single run at `medium` effort. Claude Opus 5.5, at the same effort level, scored 86.6% at $0.84 USD per attempt. The shared setting means different things for the two models: `medium` is Opus 5.5's default, whereas Fable 5.2's default on the Messages API is `high`. These costs are stated per attempt rather than per solved task.